Ownership of a cloud session in the Claude Enterprise Compliance API is never shared between a person and an agent. When a Slack mention starts an agent-owned Claude Tag session, the record has no user and carries a `cagt_` identifier in `agent_id`. When a person owns the session, the agent field is `null` and the person's ID and email address are given, although the address is `null` once they have left the organizations readable by the Compliance Access Key. Those details live in the remote session's `user` object, as `id` and `email_address`.